`tool_use_id` in a `user.tool_confirmation` event tells Claude Managed Agents which paused tool call you are answering. Despite its name, it takes the event ID (`sevt_...`) of the triggering `agent.tool_use`, `agent.mcp_tool_use` or `agent.custom_tool_use` event, not a `toolu_` ID. The confirmation serves both `always_ask` pauses and `auto` calls that pause, and a single `events` request can carry several of them.

```json
{ "type": "user.tool_confirmation", "tool_use_id": "sevt_abc123", "result": "allow" }
```